Halfway through consolidating a banking assistant, a QA engineer isn't sure what to score now that some specialist bots remain and others are gone. Anthropic's October 22, 2026 guidance on folding subagents into the main agent loop gives measures for each stage. As a starting point for answer quality, grade the agent's final message against a rubric. While an orchestrator still dispatches work, also track routing accuracy, meaning whether it picked the right subagent. After a subagent has been folded in, replace that check with whether the agent loaded the right skill or called the right tool. Over time, Anthropic advises working toward task-completion evals, since task completion matters most when comparing one architecture against another.